The platform team behind an internal code-review bot already runs its logging and storage in the company's own cloud account. They want one of Claude's most capable models, such as Claude Fable 5.2, and they would like the records used for safety monitoring to sit in that same account.

Enterprise Frontier Safeguards (EFS), a beta offering for eligible organizations, is meant for this combination: the most capable models, with Sealed Safety Data kept in the customer's cloud account. Sealed Safety Data is the prompts, responses and model reasoning, encrypted in Anthropic's format.

Choosing EFS brings two parts together. The first is customer-owned storage, a bucket that receives the Sealed Safety Data. The second is review by the company's own people of Safety Cases, the flagged cases that automated safety monitoring finds. The team should plan for both a bucket and reviewers, since EFS includes both.